A product designer has already set up several server connections in the Claude app on her computer. Now that she is learning to work in the terminal, she doesn't want to enter them all again. A teammate has also sent her one more server definition as a block of JSON.

Claude Code 0.2.36 added a command for each case. Claude Code is Anthropic's agentic coding tool for the terminal, and it accepts MCP servers that users add. To import MCP servers from Claude Desktop, she would run:

```bash
claude mcp add-from-claude-desktop
```

To add an MCP server as a JSON string, such as the one from her teammate, the form was:

```bash
claude mcp add-json <n> <json>
```